**A threat-actor quiz with a blank spring chapter**

A verified training company uses Claude Mythos 5 to draft quiz questions about notable attack campaigns for new analysts. The editor wants a chapter on events from April 2026 and asks the developer whether the model can write it from memory.

It shouldn't be expected to. Claude Mythos 5 has a training data cutoff of January 2026, and its reliable knowledge cutoff is January 2026 as well. The reliable knowledge cutoff is the date through which a model's knowledge is most extensive and reliable. Since the two dates coincide for this model, there is no later stretch of training data to lean on.

April 2026 falls after both. For that chapter the developer includes the relevant write-ups in the prompt, using the 1M-token context window of Claude Mythos 5, and has the questions drafted from that supplied text.